**`SendMessage` and `ListAgents` in Claude Code 2.1.239**

`SendMessage` lets Claude Code sessions message each other, and `ListAgents` lets them find each other. Claude Code 2.1.239 (August 21, 2026) made this cross-session messaging available on Windows, so sessions across your machines could use both there as on macOS and Linux. The release also extended `ListAgents`: it started telling a session its own name, the one peers use to message it. Both `ListAgents` and `/list-agents` began listing live teammates, where earlier only subagents and other sessions appeared.